**Q: A colleague told me that the eval setup Descript described at Code w/ Claude 2026 only scored output quality and took a few days to run for each new model. Did I hear that right?**

That is mistaken on both counts, going by the description of Descript's session "Evals for subjective, stateful agents" at Code w/ Claude 2026, Anthropic's developer conference. The description says the team built an evaluation (eval) system that is rubric-driven and replayable, using real user projects as its material. It reports five kinds of signal: quality, cost, latency, errors and tokens. The stated turnaround is under 6 hours per model change. Yikai Zhu and Ajay Arasanipalai of Descript presented the session in San Francisco on May 7, 2026.